Invoking and testing an interceptor from the command line is a capability that the Model Context Protocol (MCP) Interceptors Working Group intends to deliver. The interceptor under test would be either a validator, which gives a pass or fail result, or a mutator, which changes a context payload. The group's 2026-04-21 charter treats this tooling as a measure of success and tracks it under the work item "CLI client for interceptor invocation and testing". That item was marked Ideating, not In Progress, in the charter.